An application that has hit a Claude API rate limit cannot get around it by resending its requests with `"global"` in place of `"us"`, or the reverse. Both kinds of request are counted in a single pool, so the exhausted limit is the same one. The parameter that takes these values is `inference_geo`, which Java and PHP developers write as `inferenceGeo` and C# and Go developers write as `InferenceGeo`.